Each morning Fatima, a finance systems analyst, skims three announcement channels in Slack in case something touches the billing migration. A relevant post turns up a few times a month, and the rest of the skimming is wasted.

Claude Tag can watch those channels and report in her own channel, a Slack channel with just her and Claude. She posts this there:

```text
@Claude watch #product-announce, #eng-announce, and #design-announce. Once a day, post here anything relevant to the billing migration. Skip days with nothing.
```

Two parts of the wording do the work. Naming both the channels and the topic keeps the watch useful. Telling Claude to skip empty days keeps her channel readable. In place of three channels to skim, Fatima reads at most one post a day.